`client.messages.stream()` combined with `.get_final_message()` is the recommended default for requests in the Claude API Python SDK, including those where only the complete response matters. The request is streamed, which provides timeout protection, and `.get_final_message()` hands back the entire message. No code for individual events is required.

```python
with client.messages.stream(
    model="claude-opus-5-6",
    max_tokens=64000,
    messages=[{"role": "user", "content": "Write a story"}]
) as stream:
    final_message = stream.get_final_message()
```